**Q: Does the legal-clinic memo skill ever state any law, or is the Rule section always just a to-do?**

It can state a general rule framework when it has high confidence in it, but only as a starting point explicitly marked unverified, with a `[VERIFY: ...]` flag for state-specific details. The `memo` skill in Anthropic's anthropics/claude-for-legal repository gives this example:

```
*Framework (unverified — confirm for [State]):* Most jurisdictions recognize
an implied warranty of habitability requiring landlords to maintain
conditions fit for human occupation. Breach may give rise to rent withholding,
repair-and-deduct, or rent abatement.
[VERIFY: [State]'s specific elements and remedies]
```

The student still has to confirm the elements and remedies for the state in question.